# How one MCP tunnel spans several installs in Claude Enterprise

An MCP tunnel in Claude Enterprise is not tied to a single machine. The same tunnel can run on several clusters or hosts, and each of those places gets its own install of the tunnel stack. Clusters use the Helm chart, and hosts use Docker Compose.

Two situations call for this arrangement. One is availability: the tunnel keeps serving when a cluster or host stops. The other is migration: you move the tunnel by adding an install in the new place and then removing the old one.

## Where a request lands

Each install runs one or more tunnel clients, and any connected tunnel client can receive a request. With two installs, a request can therefore arrive at either. Two requirements follow from this:

- Every install needs the same routes.
- Every MCP server has to accept a request for a session that began through a different install.

## How many tunnel clients

The ceiling is three tunnel clients, and it applies to all installs of the tunnel added together. A Helm pod counts as one client, and so does a Docker Compose host. A cluster with two pods plus one added Docker Compose host reaches the limit.

## First host and added hosts

Docker Compose hosts play two different roles. The *first host* is the one that you set up first. It ran the setup component, unless you use your own server certificate. An *added host* joins later, runs one tunnel client, and uses the first host's server certificate and certificate authority (CA).